Max output for Claude Opus 5 is listed as 128K tokens, and that number is the limit of the synchronous Messages API. A higher ceiling exists in beta on the Message Batches API: with the `output-300k-2026-03-24` beta header, Claude Opus 5 supports up to 300K output tokens. Both parts are needed for the longer output, namely a batch request and the beta header. Synchronous Messages API calls to `claude-opus-5` stay at the 128K limit.